**`pdftoppm -f` and `-l`: page range flags**

The `-f` and `-l` flags of `pdftoppm`, a tool that converts PDF pages to images, limit which pages get converted. `-f N` names the first page, so `-f 2` starts from page 2. `-l N` names the last page, so `-l 5` stops at page 5. The example DOCX skill in Anthropic's November 19, 2025 article "How to create Skills" combines the two:

```bash
pdftoppm -jpeg -r 150 -f 2 -l 5 document.pdf page  # Converts only pages 2-5
```